A quality lead reviews the failures from her team's automated grading, where one model judges another model's answers against a key. One rejected answer looks fine to her apart from saying more than the key did, and similar wordy answers passed.

This behavior appears in the recorded run of the Claude Cookbook guide on retrieval augmented generation (July 2, 2024), which shows that an LLM judge can treat extra information inconsistently. The Claude 3.5 Sonnet judge usually accepted supplementary detail, such as additional benefits of splitting a task into subtasks. It nonetheless marked one answer incorrect for adding a method, following the Quickstart guide for API calls. The judge could not verify that method against the Correct Answer, which mentioned only claude.ai and the web Console.

The guide's judge writes an `<explanation>` alongside each `<is_correct>` verdict, so with the same format she can read why each answer failed.